**Q: What should a reader do with a claude-for-manufacturing pulse day record written under an older contract version?**

It reads the fields it knows and treats the rest as absent. The pulse day record contract states this rule and refers to the contracts README, which holds the rules that govern every handoff contract in the plugin. Each record carries a required integer, `contract_version`, and the contract as written is version 1:

```yaml
contract_version: 1
```

The records are the stored history of the `morning-plant-pulse` skill, one row per site per production day, and later runs read them to draw the trend. The producer writes every field at emit time, and a reader never adds anything to a record afterwards. The plugin is in Anthropic's claude-plugins-official repository.